**First week with Claude in Slack. Is the Plugins API what I call to see or change which plugins a Bundle loads?**

No, use the Bundle plugins endpoints of the Claude Tag API, which get and update the plugins of a Claude Tag Bundle (a Bundle gives Claude tools in Slack). The Plugins API is where you upload a plugin, change its contents, or list your organization's plugin IDs.

Reading a Bundle's list in Python needs an Enterprise Admin API key with `read:claude_tag`:

```python
client = anthropic.Anthropic()

result = client.beta.organization.claude_tag.bundles.plugins.retrieve(
    "capp_011CZkZjLP1cWxj5EtMmdgbq"
)

for plugin_id in result.plugin_ids:
    print(plugin_id)
```

The matching `update` method needs `write:claude_tag` and replaces the whole list, removing any plugin left out. The Claude Tag API is in beta and available only to Claude Enterprise organizations.